Deploy on AWS, a Claude marketplace plugin for deploying applications to Amazon Web Services, is powered by three MCP servers, each with its own role. The `awsknowledge` server handles architecture validation and AWS documentation. The `awspricing` server performs real-time cost calculations. The `awsiac` server provides best practices for infrastructure as code, the approach of describing cloud resources in code.